**If I attach a session store in the Claude Agent SDK, transcripts go straight to my database and never touch the disk, correct?**

No, the store is a mirror rather than a replacement for local writes. The Agent SDK uses a dual-write architecture in both TypeScript and Python. The Claude Code subprocess that runs the agent writes transcript entries to local disk first. The SDK then forwards those entries to the `append()` method of your `SessionStore` adapter, which you pass as `sessionStore` in TypeScript or `session_store` in Python.

So the order is always disk first, store second. How long the local copy lasts depends on how the run began: a fresh session keeps its local transcript afterward, while a run resumed from the store deletes its local copy when it ends.